`output.title` on the `Claude Code Review` check run is what a merge-gating CI script should read first, ahead of the severity counts from Claude's Code Review service:

```bash
gh api repos/OWNER/REPO/check-runs/CHECK_RUN_ID --jq .output.title
```

Handle the cases in order. A title starting with `Code review not repeated` means Important findings from an earlier review are still open and the severity line (the JSON counts) is omitted, so fail the job. A title ending with `no new changes` passes without reading counts. After those checks, fail when `normal`, the count of Important findings, is above zero.